# Worked example: reading an effort curve for a Claude coding agent

A team running a coding agent on Claude Opus 5.5 wants lower costs and is considering adding a second model. The earlier move is to sweep `effort`, the parameter that governs the amount of thinking, tool calling and self-verification per request. Lower settings usually cost less per task, at an accuracy price that depends on both model and task.

Anthropic's sweep of Claude Opus 5.5 on a SWE-bench Pro subset shows what the output looks like. Costs are per task, not per solved task.

| Effort | Tasks solved | Cost per task |
| --- | --- | --- |
| `low` | 87.4% | $0.11 USD |
| `medium` (default) | 92.8% | $0.21 USD |
| `high` | 95.3% | $0.29 USD |
| `xhigh` (a single run) | 96.7% | $0.74 USD |

Subtracting adjacent rows prices each step. Going from `low` to `medium` adds 5.4 points for $0.10 USD, `medium` to `high` adds 2.5 points for $0.08 USD, and `high` to `xhigh` adds 1.4 points for $0.45 USD.

Claude Sonnet 5.5, whose default is `high`, shows the same real tradeoff on long-horizon coding. Dropping it to `medium` cost about 7 points on the SWE-bench Pro subset for about 59% of the cost per task. On an internal agentic-coding benchmark it scored 62.7% at `medium` against 77.8% at `high`. Re-running failed tasks at higher effort turns this tradeoff back into a saving, provided a failure signal such as tests exists.

The team's next step is to repeat the exercise with two or three levels on a sample of its own traffic. Any multimodel architecture it later proposes must outperform that single-model curve.